# Questions about miniprotein binders as drug candidates

The answers reflect the thresholds reference of binder-gauntlet, a skill for designing de novo miniprotein binders in the anthropics/life-sciences repository.

**Do these proteins express?**
In the one large public test that the reference identifies, round 2 of the Adaptyv EGFR competition, 378/400 designs expressed once designers had added an expression proxy. SolubleMPNN was recommended as a final check in Adaptyv's blog posts.

**How stable are they?**
A melting temperature above 70 °C is typical and many exceed 90 °C, along with trypsin resistance and weeks of survival at room temperature. Among the citations are Tsuboyama et al. (Nature 2023; 776,298 measurements, domains of 40–72 amino acids) and Rocklin et al. (Science 2017; over 15,000 designs, protease stability by display).

**How long do they stay in circulation?**
Unmodified small proteins clear in minutes to hours. Proteins well below the size of albumin (67 kDa) are filtered by the kidney, with a practical cut-off of about 30–50 kDa. Ecallantide (7 kDa) has a half-life of 2.0 h, and anakinra (17 kDa) has one of 4–6 h.

**Can sequence predict pharmacokinetics (PK)?**
No validated sequence-to-PK model exists for non-antibody proteins. Format sets the half-life, through Fc fusion, albumin binding or PEG/PAS/XTEN.

**What lies behind anti-drug antibodies?**
Jawa et al. (Front Immunol 2020) give the consensus view that a T-cell-dependent response is the root cause. The driver may be the drug's sequence, aggregates, impurities, host-cell proteins or immune modulation from target engagement. For HLA-II prediction, the reference names IEDB tools and NetMHCIIpan 4.x, which comes from DTU under an academic licence.